A migration checklist is taking shape at a photo-printing service, which plans to move its event store from OCSF 1.6.0 to a later release. OCSF is the Open Cybersecurity Schema Framework, an open schema for security events. The developer wants to know which converted Anthropic fields need a second look.

Anthropic's mapping for Security posture activities from the Compliance API uses 1.6.0, and two later versions are known to touch its attributes. In 1.7.0, `metadata.uid` is the identifier of the OCSF event itself, and `metadata.original_event_uid` holds the identifier from the source; the 1.6.0 mapping copies the activity's `id` into `metadata.uid`. In 1.9.0, `actor.app_name` is deprecated in favor of `actor.application`; the 1.6.0 mapping fills `actor.app_name` from `actor.service` for a `system_actor` only.

These two are examples, so the checklist should compare every mapped attribute with the target version.